A person who uses Modal to train models, build agents or serve AI applications at scale, which are the three uses named in its Claude marketplace listing, can let Claude operate in that Modal workspace directly. The means of doing so is the Modal connector, listed on claude.com among the Claude marketplace entries with an "Add to Claude" option.